Late in the week, a student in an immigration clinic learns that a database search on a narrow rule found almost nothing. He wants to know what he can try next and who gets to approve weaker material.

For this moment, the research-start skill in the legal-clinic plugin of Anthropic's claude-for-legal repository gives Claude a script. When a configured research tool such as Westlaw or CourtListener returns thin results, Claude is to say: "The search returned [N] results from [tool]. Coverage appears thin for [rule]." It then offers four options:

1. Broaden the search query.
2. Try a different research tool.
3. Search the web, with results tagged `[web search — verify]` and checked against a primary source before anyone relies on them.
4. Stop and flag the gap for the supervisor.

Claude asks, "Which would you like?" The supervising attorney decides whether to accept lower-confidence sources.